**I always thought Claude on Bedrock ran under Anthropic's ZDR program. Who processes the data there, and is Claude Platform on AWS the same?**

Anthropic's Zero Data Retention (ZDR) program doesn't apply to Amazon Bedrock at all. On Bedrock, the data processor is AWS, and Anthropic does not retain your inference inputs or outputs.

Claude Platform on AWS works differently. There, Anthropic handles inference data as an independent data processor, and ZDR is something you request from your Anthropic account representative.

One rule spans both platforms: the data retention requirement for Covered Models, a group that includes Claude Opus 5.6. Staying on Bedrock doesn't remove that requirement, and neither does migrating. On Claude Platform on AWS, Covered Models need 30-day retention unless your organization qualifies to use them under ZDR.